# Five mistaken assumptions about thinking events in the Claude API

The first four assumptions involve the estimated token count, a beta feature enabled by the `thinking-token-count-2026-05-13` header. It adds `estimated_tokens` to the `thinking_delta` events that stream a thinking block.

**"The newest value is the total."** Each number covers only the reasoning tokens since the previous estimate, approximately. A running total is the sum of the numbers, skipping any `null`, which marks an event without an estimate. After values of 200, `null` and 75, the total is 275, not 75.

**"The sum is what gets billed."** The sum is an approximation for showing progress. Billed tokens are reported in `usage`.

**"The header works with every `display` value on every model."** That holds for Claude Opus 5.6 and Claude Sonnet 5.6. Other models send estimates for every value but `"summarized"`, the one that returns a summary of the reasoning.

**"A `thinking_delta` always belongs to a block with text."** When reasoning is redacted for safety, the API can return a `redacted_thinking` block, which has encrypted data and no text field. Estimate events can show up in those blocks, so code that builds blocks from the stream on its own has to handle them. In Python, over parsed events:

```python
delta = event["delta"]
total += delta.get("estimated_tokens") or 0
if block["type"] == "thinking":
    block["thinking"] += delta["thinking"]
```

**"An empty `thinking` field means failure, so the block can be discarded."** A response that finishes normally can still lack a summary, which is why code should always tolerate the empty string. The `signature` holds the full thinking in encrypted form, and a block that has one is sent back as usual.